Mei writes Python in PyCharm during the day and tinkers with a web project in Cursor at night. She copies code back and forth between her editors and a terminal window because she thinks her Claude Pro plan only works on the command line.

Pro, Max, and Ultra plans also cover Claude Code in supported IDEs. These include VS Code, Cursor and other VS Code forks, and JetBrains IDEs such as IntelliJ and PyCharm, so both of Mei's editors qualify. She installs the extension for each IDE and logs in with the same Claude credentials she uses in the terminal.

Working inside an editor doesn't give her a separate pool of usage. Claude Code activity in an IDE counts toward the same usage limits that are shared across Claude and Claude Code.